"Ticket routing" and "Customer support agent" are the two Claude Platform use-case guides that deal with customer support, and they cover different jobs. Ticket routing gives best practices for using Claude to classify customer support tickets and route them at scale. Customer support agent is about building intelligent, context-aware chatbots with Claude to enhance customer support interactions. Both are in-depth production guides from Anthropic.